The Find Your Great connector, which gives Claude read-only access to a user's record of work, divides what Claude can read into six scopes, or categories of data. The six are Work Activity, Career Signals, Patterns, Plans & Goals, Impact Updates and Team. Which of them Claude gets is up to the user, who chooses the scopes to grant on the consent screen.